A homework-help app in Python lets Claude use a calculator tool and then write an explanation. Now and then the explanation ends mid-sentence. The developer's error handler never fires, and they wonder whether another turn with the rest of the text is on its way.

The app uses the beta tool runner of the Claude API's Python SDK, `client.beta.messages.tool_runner(...)`, which manages model turns and tool calls. In this runner, a truncated text answer is simply the final message. The shortened explanation is what the run delivers.

When streaming with `stream=True`, the app reads each turn's message and inspects `stop_reason`, the field giving the reason the turn ended. Anything other than `tool_use` or `pause_turn` ends the loop:

```python
message = stream.get_final_message()
if message.stop_reason not in ("tool_use", "pause_turn"):
    break
```

For such a turn the app never calls `runner.generate_tool_call_response()`, since that method executes the tools.